**A plugin count of zero in a validation report**

Suppose `validate_archive` or `validate_repository` in the Claude Enterprise Plugins API returns `total_plugin_count` of `0` for a marketplace you know declares several plugins. That value is what the report shows when `marketplace.json` could not be read. The explanation lies in the fields reserved for a validation that could not examine anything, which happens if the content was unreachable or if `marketplace.json` is absent, malformed or beyond a limit. Those fields are `manifest_error` and `manifest_error_code`.